Workspace keys are not valid credentials for the Claude Code Analytics API, and neither is any other key scoped to a single workspace. These endpoints are part of the Admin API and accept a Console Admin API key, an access token with the `org:admin` scope, or a personal or service account key scoped to the organization. A personal or service account key carries the permissions of the user or service account it belongs to.